When outreach goes to a whole list, the business owner is shown one prospect's example fully worked out, together with the plan for personalizing the rest. In a fictional sample of 12 prospects, message 1 to Ridgeline Property Group appears in full, and a two-column table headed "Company" and "Message 1 opens with" covers how the other 11 begin. Claude receives this instruction for batches from the output template of the outreach-composer skill, which belongs to Anthropic's Small Business plugin in the anthropics/knowledge-work-plugins repository.